A deferred tool that Claude located on one turn doesn't have to be searched for again on a later turn. If `get_weather` was discovered at the start of a chat, Claude can reuse it several messages afterward. This works because the earlier search results stay in the message history, and the Claude API turns the pointers inside them into complete tool definitions wherever in the conversation they appear. Those pointers are the `tool_reference` blocks used by the tool search tool.